A developer at a retail chain wrote a tool that shuts off requests for unwanted Claude integrations. One call came back with `503`, and he assumed nothing had happened. Then two store managers mentioned that their requests had been turned down.

The Set Connector Request Block endpoint of the Claude API works in steps that each take effect on their own. A `503` means the call may have stopped part of the way: the members it denied stay denied, and no block was recorded. His tool should not treat the failure as a clean rollback.

Repeating the same call, `POST /v1/organizations/connector_request_blocks/{directory_connector_id}`, finishes the work. The retry needs the same Admin API key scope, `write:connector_requests`, and the header `anthropic-beta: ce-connectors-2026-09-16`. The Connectors API is in beta for Claude Enterprise organizations only and is unavailable to organizations with HIPAA readiness enabled.